**Q: In VS Code, if the window reloads in the middle of a Claude Code turn, the turn falls back to Manual mode, doesn't it? That's what I remember.**

That was the earlier behavior. Claude Code 2.1.346 changed it: in VS Code, a turn that a window reload interrupts now goes on in the mode you sent it in, instead of in Manual.

The release brought other VS Code changes as well. It added support for MCP servers that ask you to open a link, such as a sign-in page, and for their forms in the panel's old look. It also changed the usage bars so that they warn at the same percentages as claude.ai.